A script that manages workspaces on Claude Models on Google Cloud (Anthropic managed) has no key to send, because the offering doesn't support regular API keys and doesn't support Admin API keys. The script authenticates with Google Cloud credentials. With those credentials it reaches workspaces through the Admin API, which is one of two places to manage them; the other is the Claude Console.